**In Anthropic's sample response for organization rate limits, both Opus rows have identical numbers. Is that one pool printed twice, and are those my numbers too?**

Neither. In that example from `/v1/organizations/rate_limits` (the Rate Limits API), "Claude Opus 5.5" and "Claude Opus 4.x" are separate entries with different group IDs, `rlg_01Hq7YkP3mZ9dTwRx4cVbN2s` and `rlg_01Kd5wMv8nSq2LcXy6tRfJ4b`. Each entry is one rate limit group with its own list of limits, and in this response both lists read:

```json
[
  { "type": "requests_per_minute", "value": 4000 },
  { "type": "input_tokens_per_minute", "value": 10000000 },
  { "type": "output_tokens_per_minute", "value": 800000 }
]
```

The figures are example values from a single response. Read your own organization's limits by calling the endpoint with Admin API credentials, and don't hardcode them, because fixed values drift when Anthropic adjusts limits.